Measuring the end-to-end accuracy of a retrieval augmented generation (RAG) system requires a true or false verdict for every question. The Claude Cookbook guide "Retrieval augmented generation" (July 2, 2024) gets that verdict, with written reasoning, from a judge model that checks the Generated Answer against the Correct Answer. In the recorded run, Claude 3.5 Sonnet judged, placing its reasoning in `<explanation>` and its verdict in `<is_correct>`, both wrapped in `<content>`:

```
<content>
<explanation>The Generated Answer is missing a critical piece of information ...</explanation>
<is_correct>false</is_correct>
</content>
```